**In the Zoom plugin's `executeWithDegradation` function, an operation that lists two scopes needs a token that holds both, correct? One isn't enough?**

Correct. `executeWithDegradation(operations, accessToken)` is a sample for your own backend, given in the authorization-patterns reference of the partner-built Zoom plugin for Claude. It fetches token info with `getTokenInfo(accessToken)` and splits `tokenInfo.scope` on spaces to get a list of scopes. It then checks each operation in turn:

```javascript
const tokenInfo = await getTokenInfo(accessToken);
const tokenScopes = tokenInfo.scope.split(' ');

for (const op of operations) {
  const hasPermission = op.requiredScopes.every(
    scope => tokenScopes.includes(scope)
  );
  // ...
}
```

Because the check uses `every`, an operation counts as permitted only when the token holds all of the scopes in its `requiredScopes` array. One missing scope makes `hasPermission` false.